# Code review: a cleanup script for Claude Tag Bundle credentials

The script under review uses the Python SDK and the Claude Tag API (beta, Claude Enterprise only) to empty a Claude Tag Bundle of the credentials that Claude uses for outside services.

```python
import anthropic

client = anthropic.Anthropic()
bundle = "capp_011CZkZjLP1cWxj5EtMmdgbq"

for credential in client.beta.organization.claude_tag.bundles.credentials.list(bundle):
    deleted = client.beta.organization.claude_tag.bundles.credentials.delete(
        credential.id,
        bundle_id=bundle,
    )
    print(deleted.bundle_credential_id)
```

**The call shape is right.** The credential ID goes first and `bundle_id` is a keyword argument. Logging `bundle_credential_id` records the ID of what was removed. A port to Java would read `bundleCredentialId`, PHP uses `bundleCredentialID`, and both C# and Go use `BundleCredentialID`.

**The loop is wider than the description claims.** The pull request says it removes what our tooling created. The list also returns credentials that colleagues added in claude.ai, and a key with the `write:claude_tag` scope is able to update or delete those unless they are read-only. Please delete from an explicit list of IDs, and confirm that few people hold this key.

**Read-only entries need handling.** The API can't delete a credential whose `read_only` is `true`. Skip those and report them so that someone removes them in claude.ai.

**There is no undo.** Before running, confirm that we have our own copy of any secret we might want to add again.

**Deleting doesn't revoke.** Claude's access through each credential stops within about a minute, yet the secret remains valid at the outside service. For any secret that leaked, add a follow-up task to revoke it at that service.